**I love the little Option-key box that Claude Desktop gives me on my Mac, but I thought it only knew about brand-new chats. Can it show me what I was talking about earlier?**

It can show your recent ones. That box is quick entry, the Claude Desktop feature on macOS that opens when you double-tap Option (the default shortcut, once enabled). Typing in it starts a new chat, but if you click "New chat" in the text box, you'll see your five most recent conversations. Quick entry runs on macOS 12 or later and needs Claude Desktop running, even if only in the background.